**What is the Meta VR plugin in the Claude marketplace actually for?**

Meta VR is a plugin listed in the Claude marketplace that supplies agent skills for developing on Meta VR and Horizon OS. Its listing says it helps a coding agent with a range of development tasks: debugging Meta VR apps, analyzing performance, setting up projects, working in Unity and WebXR workflows, integrating the Spatial SDK and the Platform SDK, running store submission checks, and handling metavr device workflows. The skills in the plugin each address a particular kind of job, such as porting an Android app or upgrading to a newer Horizon OS SDK version.